At 12:00 AM UTC, the daily spend limit for risk detection resets on a self-hosted Claude Managed Agents server. Once that time passes, you can start a check with **Run check**, or wait for the daily one. Selecting fewer agents, which an administrator can do, is the way to keep below the limit. The console signals that you've run into it with "Risk detection limit reached", and it can also display **Couldn't check any sessions**.